**Why not wait for the "too big" error?**

Suppose an agent writing a long research report asks for a summary only after the Claude API reports that the conversation is too big. The plan fails, since writing a summary requires Claude to read the entire conversation, and there is no longer room for that. The summary must be requested earlier. For this reason, server-side compaction (beta, header `compact-2026-09-04`) is used with a token limit of your own choosing, set well under the context window. Request the summary as soon as `input_tokens` plus `output_tokens` passes it.